On August 5, 2026, Claude Enterprise customers gained beta access to a way of enforcing data loss prevention (DLP) policy inline, meaning that content is checked on its way to Claude and unapproved content is blocked before it arrives. Anthropic's announcement and the beta's availability fell on that same date, and the release was for Claude Enterprise customers. Anthropic named the feature inference hooks.